Claude Sonnet 5.5's base price, $2 input and $10 output per million tokens, equals that of Claude Sonnet 5.6. Two current models cost more: Claude Opus 5.6 at $4 / $20 and Claude Fable 5.2 at $8 / $40. One starts lower, namely Claude Haiku 5.5, whose pricing begins from $0.10 / $0.50. Each pair lists the input price first and the output price second.